# Questions and answers: giving Claude Code tasks without much typing

**Why dictate prompts?**
You speak roughly 3× faster than you type, and spoken prompts end up more detailed as a result. Most of the Claude Code team's coding is done by speaking.

**How do I dictate in the terminal?**
In the Claude Code CLI, run `/voice` and then hold the space bar. On a Mac there is a second route: hit fn twice to use macOS system dictation, which works in any terminal.

**What about Desktop and iOS?**
On Desktop, press the voice button, which has a microphone icon. On iOS, enable dictation in your system settings.

**Is voice always available?**
No. Claude Code's voice capability is off by default, and your organization's policy may disable it.

**Can I send tasks from my phone?**
Yes. Install the Claude app for iOS or Android and tap the Code tab. An iMessage plugin from the official marketplace also lets you send tasks from any Apple device:

```
/plugin install imessage@claude-plugins-official
```

**Does every task need a long prompt?**
Bug fixes often need very few words. Enable the Slack MCP, the integration that connects Claude Code to Slack, then paste a bug thread and say "fix". For a failing build, say "go fix the failing CI tests" and resist micromanaging how Claude does it. When a distributed system misbehaves, pointing Claude at the docker logs gives it material to troubleshoot from.